**Adjusting how deeply Claude Opus 5.5, Opus 5.6 and Sonnet 5.6 think**

Since Claude Opus 5.5, Claude Opus 5.6 and Claude Sonnet 5.6 reject both a thinking budget and disabled thinking, depth is tuned in the Messages API with a different field: `effort`, nested under `output_config`. A request that sets nothing runs at `medium` on these models. Code moved from Claude Opus 5, whose default is `high`, therefore lands on a lower level unless the body includes `"output_config": {"effort": "high"}`.